`2025-06-27`, the final part of the Claude API beta name `context-management-2025-06-27`, is a release date: it indicates that the context editing beta was released on June 27, 2025. Beta names, which enable experimental features through the `anthropic-beta` header or the SDK's `betas` parameter, typically end in this `YYYY-MM-DD` form, ordered year, month, day. The date is part of the name itself, so a request sends it unchanged along with the rest of the documented string.